**Same model string for Claude Fable 5 on every cloud?**

On most platforms, yes, with Amazon Bedrock as the exception. The plain ID `claude-fable-5` applies on five platforms:

- Claude API
- Microsoft Foundry
- Claude Platform on AWS
- Claude Models on Google Cloud (Google managed)
- Claude Models on Google Cloud (Anthropic managed)

Amazon Bedrock adds a prefix, giving `anthropic.claude-fable-5`. Amazon Bedrock (bedrock-runtime) adds a longer one, giving `global.anthropic.claude-fable-5`.

The AWS options are the easiest to mix up. Claude Platform on AWS takes the unprefixed `claude-fable-5`, while the two Bedrock routes each have their own prefixed form. If your code targets several platforms, keep the Claude Fable 5 ID in per-platform configuration instead of hardcoding one string.